**Fine-grained tool streaming keeps the standard assembly rules**

Fine-grained tool streaming is the Claude API feature that sends a tool's input to the client as Claude generates it. It is enabled per user-defined tool by setting `eager_input_streaming` to `true` on a streaming request. The feature leaves the accumulation contract untouched: the client joins `partial_json` fragments and parses them when the block closes, exactly as in standard tool-use streaming. What it changes is the guarantee on the result. The server forwards fragments without validating them, so the joined string might not be valid JSON, and the parse needs a guard.